Attack surface reduction is a traditional security technique that Anthropic's Zero Trust for AI Agents guide ranks among the most effective ways to mitigate prompt injection. Applied to agents, it means limiting who or what can interact with the agentic system. According to the guide, if interaction can be confined to trusted personnel and resources, a malicious actor's ability to hijack the system is severely limited.